To see which content Anthropic has preserved past standard retention, an organization with Access Transparency on Claude Platform queries `/v1/compliance/activities`, the Activity Feed endpoint of the Compliance API, and narrows it to preservation records. The technique matches the one for `anthropic_access` events, the records of human views; only the filter value changes, to `activity_types[]=cmek_preserve`. With curl:

```bash
curl --fail-with-body -sS -G \
  "https://api.anthropic.com/v1/compliance/activities" \
  --data-urlencode "activity_types[]=cmek_preserve" \
  --data-urlencode "limit=50" \
  -H "x-api-key: $ANTHROPIC_COMPLIANCE_ACCESS_KEY" \
  -H "anthropic-version: 2026-10-21"
```